Five IAM roles whose names end in `-ingest`, `-read`, `-maintenance`, `-media-erasure` and `-verify` appear in an AWS account after the Terraform setup for a customer-held Enterprise Frontier Safeguards (EFS) bucket on Amazon S3. Each name follows the pattern `anthropic-efs-${local.role_digest}-${each.key}`, where the digest is 20 characters derived from the organization id, any user profile ID and the bucket name. None of them exists until the bucket policy does. All five come from a single resource, `aws_iam_role.anthropic`, with `for_each = local.roles`. Customers should run the Claude Console's version of `customer-bucket-setup.tf`, since the one in Anthropic's documentation is for reading and must not be deployed.